**How should a slide be laid out under the Market Researcher's competitive-analysis skill?**

A slide has three parts, stacked from top to bottom, according to the slide structure template in `references/schemas.md` of the competitive-analysis skill, which belongs to the Market Researcher agent plugin in Anthropic's anthropics/financial-services repository. At the top is a headline, marked in the template as "[Insight headline, not topic]", meaning that it states a finding instead of naming the slide's subject. The middle holds the main content. At the bottom is a footer line that gives a citation and its date in this form:

```
Source: [Citation] ([Date])
```